**Moving your own Claude Design work versus the whole organization's**

On Team and Enterprise plans, an Owner or the Primary Owner leaving standalone Claude Design decides how wide the move to Claude should be. For items they own personally, they use "Choose projects" or "Move all your projects." For every project, template, and design system in the organization, they use "Move everything," which is relabeled "Move what's left" when a previous full move left some items behind. Admins can't launch the organization-wide move, and it requires Claude Design and Artifacts to be enabled in Organization settings.